**Dictation in Claude Code fails on my office network, which goes through a proxy. I see `Dictation error: Couldn’t connect to the speech service`. Where do I start?**

Start by looking for a certificate error. When you're behind a proxy and voice dictation shows that message, or the related `Dictation error: WebSocket error:`, check whether there is an error such as `unable to get local issuer certificate`. That is the known case of dictation failing behind a TLS-inspecting proxy. The connection matters because Claude Code doesn't process audio locally: it streams your recording to Anthropic's servers for transcription.